Is the appliance manual being reused or not? A developer of a repair-technician chat service has been timing requests with a stopwatch function in Rust and guessing from the numbers.

The Claude API reports the answer in each response. Prompt caching lets a request read previously cached prompt content, and the Rust SDK (the beta `anthropic` crate) exposes the count of tokens read from the cache as `message.usage.cache_read_input_tokens`.

```rust
use anthropic::types::messages::{CacheControl, TextBlockParam};

let system = TextBlockParam::new(manual_text).cache_control(CacheControl::ephemeral());
let message = client.messages().create(params.system([system])).await?;
println!("cached tokens read: {:?}", message.usage.cache_read_input_tokens);
```

Logging that field for each request replaces the timing guesswork with a token count. If the developer later turns the count into money, the price of a cache read differs by model, so the rate must be the one for the model in use.